Developers who want to know how Model Context Protocol (MCP) implementations were meant to handle refresh token issuance and requests, especially against an Authorization Server that supports the `offline_access` scope, will find that design in SEP-2207, "OIDC-Flavored Refresh Token Guidance." It dates from 2026-02-04, belongs to the Standards Track and is Final. Its text does not track changes made to MCP after finalization, so anyone implementing the behavior should take binding requirements from the current specification and changelog and treat SEP-2207 as the record of what was accepted.